`LiveTranscriptionLanguage` is an enum in the Zoom Video SDK for Web, imported from `@zoom/videosdk`, that names languages for live transcription. The live transcription guide in the Zoom plugin, part of Anthropic's knowledge-work-plugins repository, lists ten of its values and adds "... and more", so the list below is incomplete.

```typescript
LiveTranscriptionLanguage.English
LiveTranscriptionLanguage.Spanish
LiveTranscriptionLanguage.French
LiveTranscriptionLanguage.German
LiveTranscriptionLanguage.Italian
LiveTranscriptionLanguage.Portuguese
LiveTranscriptionLanguage.Russian
LiveTranscriptionLanguage.Chinese
LiveTranscriptionLanguage.Japanese
LiveTranscriptionLanguage.Korean
```